`max_iterations` may be left out of a `user.define_outcome` event, the Claude Managed Agents (beta) event that starts a loop of iterating, grading against a rubric and revising. When it is absent, the value used is 3. When it is present, it is an integer and can be no higher than 20. Reaching this cap is one of the ways the loop ends, alongside meeting the rubric and being interrupted.